While testing a Windows app that records Zoom research interviews, Amara needs a signal that the saved video is finished so that her transcription step can begin. According to the Windows Meeting SDK guide in the Zoom plugin (anthropics/knowledge-work-plugins), the work continues after `StopRecording()`: Zoom uses a process called `zTscoder.exe` to convert the local recording to MP4.

An app can monitor that process to learn when the recording is ready. The guide's example keeps the name in a wide string and passes it to `IsProcessRunning`, a helper that searches the running Windows processes for that name.

```cpp
const std::wstring encoderProcess = L"zTscoder.exe";

if (IsProcessRunning(encoderProcess)) {
    encoderHasStarted = true;
}
```

Once `zTscoder.exe` has been seen running and is later gone, the example considers conversion finished. Amara's next step can start at that point.